**Comparison: Biological and Technical Risk in the Bio-Research Plugin**

Two kinds of assumption are separated in the risk assessment skill of Anthropic's Bio-Research plugin. Assumptions about biological reality are facts that are either true or false and will not change during the project. Assumptions about technical capability concern what technology can do, and these can change as methods improve.

| | Biological reality | Technical capability |
|---|---|---|
| Label in the table | Bio | Tech |
| Example | Two proteins physically interact | An assay has sufficient throughput |
| PubMed evidence tied to it | Biological evidence about the system informs this risk | Precedents of similar work reduce this risk |

**What they share.** Both kinds appear in the Assumption Analysis Table on page 1 of the skill's Risk Assessment Document. Alongside its type, each assumption has a risk score (1 is very likely, 5 very unlikely), a time to test in months and notes giving the rationale. The summary reports total assumptions, those at high risk (4-5), those at high risk and late (>18 months), the critical path of dependent assumptions, and an overall Green/Yellow/Red light.

**How the literature calibrates them.** Phase 7, Literature Validation, instructs Claude to search PubMed to calibrate the risk assessments. Besides precedents and biological evidence, the search covers technical benchmarks, meaning how well methods perform in practice, and adjacent successes on related problems.

**A remedy aimed at technical risk.** The "Change the System" strategy seeks a different biological system with similar scientific value and lower technical risk. Its example swaps intestinal epithelium, which is hard to manipulate genetically, for liver, which has easier genetic manipulation options.